**"Could not be reached. Try again shortly."**

A Claude Platform response reading "The workspace's customer-managed encryption key could not be reached. Try again shortly." arrives with status 503. Do as it says and resend the request. If the failure outlasts your retries, you have two options: look in your key management service to confirm the key's availability, or get in touch with Anthropic support. For searching logs, the error behind this wording is `cmek_key_unreachable`, one of the CMEK errors that can occur after setup.